`WorkspaceRateLimit` is the object returned by the Claude API's Set Workspace Rate Limits endpoint (`POST /v1/organizations/workspaces/{workspace_id}/rate_limits/{rate_limit_id}`). It holds the entry for the rate-limit group that the request targeted, with the request's changes applied. Its shape matches the one that `GET /v1/organizations/workspaces/{workspace_id}/rate_limits` returns.